**Worked example: adding a helper to the Anthropic SDK for Rust**

Suppose a contributor to anthropics/anthropic-sdk-rust writes a new helper, hand-written code that adds methods to a generated type, and its signature exposes a type from an outside crate. The repository's CLAUDE.md settles each decision along the way.

The first question is which crate the type comes from. The public API of the `anthropic` crate has types of `http`, `http-body`, `bytes`, `serde`, `serde_json` and `futures-core`. In this case the crate is none of the six, so its type can appear only behind a Cargo feature. If that feature is new, the contributor adds a row for it to `src/lib.md`.

Documentation comes next. The contributor writes no guide, because the repository has none and the SDK's page on the docs site explains usage. What a caller must know about the helper fits into the helper's own docs in a line or two. A code block there must compile, with its wrapper in hidden lines. The wording has to work for an SDK engineer with little Rust and for a Rust engineer meeting this API for the first time, which means full sentences and standard terms like returns, deserialize and cancel safe, as the docs of tokio or reqwest use them.

One short example is enough, since the repository keeps about one per helper. It opens with a single `//!` sentence and the command that runs it, and it is listed in `Cargo.toml`.

Tests join the one hand-written binary, `tests/helpers.rs`, in the folder for their subject, and shared fakes and fixtures belong in `tests/common`. A separate file is allowed only for a test that sets process-wide state.